**Q: Zoom device flow, got `slow_down`. Now what?**

Add 5 seconds to the polling interval and keep going. When Zoom's token endpoint answers `slow_down` during Device Authorization Flow polling, it is asking the device to poll less often; the flow has not failed. The Zoom plugin's example tracks the wait in milliseconds in `currentInterval`, so it adds 5000 and reschedules its `poll` function:

```javascript
if (errorCode === 'slow_down') {
  // Zoom wants us to slow down, increase interval by 5s
  currentInterval += 5000;
  setTimeout(poll, currentInterval);
}
```

A device that was polling every 5 seconds would therefore move to every 10 seconds after one `slow_down`, and later polls use that longer interval.